**Rules that belong to a single folder in Cowork**

Conventions sometimes apply to one folder and not to the rest of your Claude Cowork sessions. In that case, write down how Claude should work in the folder and keep the description in a file inside it, either authoring it by hand or asking Claude to create and edit it. An entry called **Folder instructions** shows up in the session once Claude reads or changes that file. The file has to be in the folder selected for the session and be named `CLAUDE.md`.